`initial_events`, the array that seeds a Claude Managed Agents (beta) session at creation, holds two entries when an outcome (a rubric-graded goal) is worded generally and depends on separate input:

1. A `user.message` containing the input, such as a bug report.
2. The `user.define_outcome` event, such as "fixes the reported bug".

Keep that sequence, and keep both events in the one array. Outside this case, an outcome is sent without a kickoff message.